# Decision guide: which Zoom Team Chat sample to start from

Zoom publishes official sample chatbots for Team Chat in its GitHub organization. The partner-built Zoom plugin for Claude, kept in the anthropics/knowledge-work-plugins repository, analyzes 10 of them in a samples reference and gives a selection guide covering five. The questions below follow that guide.

**Is this your first Zoom chatbot?** Choose chatbot-nodejs-quickstart. The guide also recommends it to anyone who wants a tutorial series or needs step-by-step guidance.

**Will the bot use a large language model (LLM)?** Choose zoom-chatbot-claude-sample. It is the pick for integrating an LLM, for conversational AI and for seeing LLM integration patterns.

**Does the bot depend on an external API?** Choose unsplash-chatbot, which the guide also names for database patterns and user preference storage.

**Are you building an enterprise integration?** Choose zoom-erp-chatbot-sample. Scheduled notifications and approval workflows point to the same sample.

**Do you want a full CRUD application?** CRUD means create, read, update and delete. Choose task-manager-sample, which is also recommended for complex state management and for seeing production architecture.

| Sample | Complexity | Recommended for |
|---|---|---|
| chatbot-nodejs-quickstart | Beginner | Newcomers, tutorials, step-by-step guidance |
| zoom-chatbot-claude-sample | Intermediate | LLM integration, conversational AI |
| unsplash-chatbot | Intermediate | External APIs, databases, user preferences |
| zoom-erp-chatbot-sample | Advanced | Enterprise integrations, scheduled notifications, approvals |
| task-manager-sample | Advanced | Full CRUD, complex state, production architecture |

All five are written for Node.js.